On a laptop that was nearly out of disk space, a game developer split her Claude Code conversation in two so she could try a different approach to enemy pathfinding. Later, in the new copy, she tried to undo the code to a point from before the split and saw `No files were restored`.

Splitting a conversation this way is called forking a session, done for example with the `--fork-session` flag or the `/branch` command. When a session is forked, Claude Code copies the original session's file backups into the fork. If it can't copy one, for example because the disk is full, that backup is missing in the fork. Any `/rewind` code restore to a checkpoint that needs the missing backup can then fail with this error. She can still undo the changes by asking Claude to reverse its edits or by restoring the files from version control.